**Names of the Python async toolset classes**

`BetaAsyncAbstractBrowserToolset20260801` is the async class for the browser toolset in the Claude Python SDK, and `BetaAsyncAbstractComputerToolset20260801` is the async class for the computer toolset. The browser toolset lets Claude navigate, read and interact with webpages. The computer toolset gives Claude desktop screenshots and use of the mouse and keyboard. Both toolsets are in beta, and you supply the driver that operates the browser or desktop.